The reading-suggestion feature of a public library's catalog crashes on its first request to Claude. The developer double-checks the model name and the spelling of each argument, yet PHP keeps reporting `Unknown named parameter $model` for this call:

```php
$stream = $client->messages->createStream(
    model: 'claude-opus-5-6',
    maxTokens: 64000,
    messages: [['role' => 'user', 'content' => 'Suggest three sea adventure novels']],
);
```

The call is written correctly; the installed Anthropic PHP SDK is too old. Versions v0.4.0 and earlier accepted a single `$params` array, so they have no parameter called `$model` to match the named argument. Named arguments require v0.5.0 or later. The fix is an upgrade through Composer:

```bash
composer require "anthropic-ai/sdk"
```

On v0.5.0 or later, the same `createStream` call with `model:`, `maxTokens:` and `messages:` is the supported form.